Code that treats every discovered value as applicable to its own app will get two things wrong in signing in with Claude, a Beta Service. It may expect a public subject, although the `sub` an app receives is pairwise every time. It may also expect ID tokens in either `ES256` or `RS256`, although an app uses just one of those algorithms. The wider lists behind both mistakes sit in the discovery document, under `subject_types_supported` (`public`, `pairwise`) and `id_token_signing_alg_values_supported`.